The Claude API is the default inference provider of a self-hosted Claude Managed Agents server, and the only one under which the server opens a direct connection to Anthropic. An inference provider is the service that answers the server's model calls, and you can configure a different one. Any provider, default or not, gets the conversation up to that point with each model call: prompts, tool inputs, and tool results are all included.